**The MCP Security IG and the Registry service**

The Model Context Protocol (MCP) Security Interest Group does not operate the hosted MCP Registry service. Running and securing that service belongs to the Registry Working Group, and the Security Interest Group provides threat input on provenance and publishing. The groups also meet elsewhere: the server identity, provenance and discovery metadata handled by the Server Card WG and Registry WG intersect with the Security IG's admission and supply-chain concerns.